The "AI policy diff" is a step in the aia-generation skill of the ai-governance-legal plugin in Anthropic's claude-for-legal repository. Every AI impact assessment the skill produces should be cross-checked against the company's AI policy commitments, which are stored in this file:

```
~/.claude/plugins/config/claude-for-legal/ai-governance-legal/CLAUDE.md
```

Claude is told to flag every mismatch it finds. A flagged mismatch must be resolved before deployment by changing either the policy or the system's design.